**Q: Which BigQuery job types get a table out to GCS or into another table, and how do I split an export across files?**

The bigquery-api skill in Anthropic's claude-tag-plugins repository documents two job types for this. An `extract` job exports a table to GCS, using `sourceTable`, `destinationUris`, `destinationFormat` and `compression` (`GZIP` or `NONE`). Put `*` in the URI for sharded output:

```json
"destinationUris": ["gs://bucket/prefix-*.csv"]
```

A `copy` job goes from table to table. It uses `sourceTable` or `sourceTables[]`, plus `destinationTable`, `writeDisposition` and `operationType`, which is one of `COPY`, `SNAPSHOT`, `RESTORE` or `CLONE`.